A technical writer wants her TypeScript agent to run an extra check only when it touches markdown files. She put a filename pattern into the filter where she registered the check, and it doesn't filter the way she expected.

The filter is a hook matcher in the Claude Agent SDK. For a tool event such as `PreToolUse`, which runs before a tool call, the matcher is tested against tool names only, never file paths or other arguments. A pattern like `"Write|Edit"` can select the tools, but the path test goes inside the callback, using `tool_input.file_path`:

```typescript
const myHook: HookCallback = async (input, toolUseID, { signal }) => {
  const preInput = input as PreToolUseHookInput;
  const toolInput = preInput.tool_input as Record<string, unknown>;
  const filePath = toolInput?.file_path as string;
  if (!filePath?.endsWith(".md")) return {}; // Skip non-markdown files
  // Process markdown files...
  return {};
};
```

Returning `{}` early skips every file whose path doesn't end in `.md`.